Model choice, credential, address, timeout and server-side tools are all set in one place when Swift code calls Claude through Apple's Foundation Models framework. The model goes in `name:`, for instance `.sonnet5` or `.opus5_5`, both `ClaudeModel` values. The credential goes in `auth:`, for instance `.apiKey(...)`. The other three are `baseURL` (default `https://api.anthropic.com`), `timeout` and `serverTools`. All five are parameters of the `ClaudeLanguageModel` initializer, the entry point of the beta Claude for Foundation Models package.